**Q: I asked Claude to update one of my installed skills using skill-creator, and it started by copying everything into `/tmp`. Why not edit the files where they are?**

The installed skill's path may be read-only. For that reason the skill-creator skill in the anthropics/claude-plugins-official repository tells Claude to copy an existing skill to a writeable location before editing. Claude copies it to `/tmp/skill-name/`, makes the edits there, and packages the `.skill` file from the copy.

A related rule covers manual packaging. If Claude packages by hand, it stages the files in `/tmp/` first and then copies the result to the output directory, since direct writes may fail due to permissions.